**Q: I'm new to this, and my team is about to switch on a feature that tries a payment again automatically. Someone mentioned the Stress-Tester skill from the Claude marketplace. At what point are we supposed to bring it in?**

Load it before you turn the retries on. The skill is `what-if-the-stress-tester-built-this`, included in the "What If the Stress-Tester Built This" plugin by Lex from SigmaStudioz. Its description says to load it before enabling automatic payment retries, repeated sends or similar feedback loops, so your feature is one of the cases it names. The same description says the skill is for pre-launch reviews of changes that can repeat an irreversible action during an outage.